The Parameter Inventory, the first phase of the Parameter Fixation Strategy in the scientific-problem-selection skill of Anthropic's Bio-Research plugin, asks why each fixed parameter of a project is fixed. A fixed parameter is a project choice, such as system or method, that the scientist has marked as one that must stay. Five reasons are offered: (A) the scientist's expertise or passion, (B) lab resources or capabilities, (C) advisor requirements, (D) thinking it is the "best" solution, and (E) historical accident, meaning the project started that way.